The bio-research plugin's Optimization Function Selection skill, in Anthropic's knowledge-work-plugins repository, assesses the Foldscope as transformative for education. Its assessment reads "Massive reach × modest utility = transformative for education": the device offers functional microscopy of medium utility, but to a very large number of students. The skill's suggested way to communicate the project is "Democratizes microscopy for global education."